**One automatic second attempt, with full history**

A failed continue request on a Claude message thread (beta) is sometimes followed by a much larger request that the application never wrote. That larger request is a single new create request carrying the whole conversation, and it comes from the SDK thread helper. The trigger is narrow. The helper does it for `thread_not_found`, for `thread_already_continued`, and for `thread_continue_in_flight`, while errors such as `thread_fingerprint_mismatch` pass through to the caller.